A contractor named Wen is writing raw JSON-RPC messages for a desktop AI application. She wants a dropdown to fill while the user types an airport, and she isn't sure which field holds what.

In Model Context Protocol (MCP) version 2026-07-28, the method is `completion/complete`, served by servers that declare the `completions` capability. The resource template, a parameterized URI, goes in `ref` with type `ref/resource`. The parameter being typed goes in `argument`, and values already settled go in `context.arguments`. Like every request, it carries the protocol version and client capabilities in `_meta`.

```json
{
  "jsonrpc": "2.0",
  "id": 3,
  "method": "completion/complete",
  "params": {
    "ref": {
      "type": "ref/resource",
      "uri": "travel://flights/{origin}/{destination}"
    },
    "argument": { "name": "destination", "value": "Bar" },
    "context": { "arguments": { "origin": "JFK" } },
    "_meta": {
      "io.modelcontextprotocol/protocolVersion": "2026-07-28",
      "io.modelcontextprotocol/clientInfo": {
        "name": "example-client",
        "version": "1.0.0"
      },
      "io.modelcontextprotocol/clientCapabilities": { "elicitation": {} }
    }
  }
}
```

Here the user has chosen `JFK` and typed "Bar" as the destination.